Red, labelled Off Track, is the most serious status in the Green/Yellow/Red framework of the stakeholder-update skill in Anthropic's product-management plugin. It describes work that is significantly behind plan, with a major blocker or risk that lacks clear mitigation. Commitments will be missed without significant intervention, such as a scope cut, a resource addition or a timeline extension. The skill's guidance is to use Red when help is genuinely needed and not to wait until it is too late.